The router in the support-desk example of anthropics/single-agent-loop-kit received the verdict "main" from the audit dated 2026-10-08, and the audit rated its confidence as high. In the words of the audit's plan, "It sees every request and already writes the final reply; it becomes the single loop." The evidence cited for this was `app/orchestrator.py:65-92` and `router.md:3,25`.